An amateur football league compiles match reports with an agent. Its Java service treats any sign of trouble as fatal: on the first error notice it abandons the connection and marks the weekend's report as failed.

That exit comes too early for Claude Managed Agents. Work can stay open after a session error event, so a client that leaves may miss whatever follows. In the Anthropic Java SDK, detect the event with `isSessionError()`, log it and continue reading:

```java
for (var event : stream) { // direct iteration needs Java SDK 3.3.0+
    if (event.isSessionError()) {
        System.out.println("\n[Error]"); // no break
    } else if (event.isSessionStatusIdle()) {
        if (!event.asSessionStatusIdle().stopReason().isRequiresAction()) break;
    } else if (event.isSessionStatusTerminated()) {
        break;
    }
}
```

The real exits are the other two branches: an idle event whose stop reason is not `requires_action` (the state of waiting on the client), and termination of the session.